Can a cleared screenshot still push a request over the Claude API's image count or request size limit? Yes. In a computer use conversation, clearing lowers the number of tokens and does no harm to the validity of Claude's thinking, yet the cleared images are counted toward those limits just the same. That is the behavior of tool result clearing, so it suits an application whose goal is fewer tokens and does not suit one whose goal is fewer counted images.